An IT consultant is setting up Anthropic's small-business plugin for a client who sells industrial pumps. The client's customer database is named among the supported CRMs, yet the consultant cannot find it in the file where the plugin declares its connections.

The database is Salesforce, and it takes a different route. According to the plugin's `shared/connector-neutrality.md`, Salesforce is reached as a custom connector that the owner adds, not through the plugin manifest (`.mcp.json`). The reason given is that its Headless 360 server has a per-org address and OAuth client, meaning both are specific to each Salesforce organisation. So the pump company's owner adds Salesforce as a custom connector. Once added, it is a peer like the other CRMs in the table, HubSpot, Monday.com and Zoho CRM, and skills may not rank it above or below them.